What keeps a political science senior awake isn't his slides but the minutes after them, when faculty start raising their hands. He has been guessing at their objections on index cards.

Claude can help him anticipate questions in the same Claude.ai conversation where he built the presentation. He asks: "Based on this presentation, what questions might professors ask? What are potential counter-arguments or opposing viewpoints I should prepare to address? I'll give you my responses and you can help me strengthen my answers." Claude proposes likely questions and challenges, he replies to each in his own words, and Claude helps improve those answers. Giving his own responses matters, since the exercise is meant to develop his thinking and let him practice before the real Q&A.